`include_inherited` controls whether the workspace endpoint of Claude's Rate Limits API (part of the Admin API) reports values that a workspace takes from its organization. With `include_inherited=true`, those inherited limit values are added to the response, and each one has `source` set to `{"type": "organization"}`. Overrides stored on the workspace keep `source` as `{"type": "workspace"}`, so the two kinds stay distinguishable. When the parameter is omitted, inherited values are absent and only overrides are returned.